**Dev server secrets in the Claude Desktop Code tab**

A dev server in Claude Desktop's Code tab (Claude Code in the desktop app) can receive a secret that is never committed to `launch.json`. On macOS and Linux, export the variable in your shell profile. On Windows, add it to your user or system environment variables. On any platform, you can save it in the local environment editor if that editor opens for you. Restart Desktop after any of these. Variables added to a saved environment or to `~/.claude/settings.json` do not reach dev servers.

```bash
# in your shell profile, macOS or Linux
export MY_SECRET=value
```